# How to create the Google OAuth client for Claude Desktop on 3P

Claude Desktop on 3P can reach Claude models on Google Cloud's Agent Platform (formerly Vertex AI) through in-app Google sign-in, where users sign in with their Google account inside the app. Devices need no preparation. The flow does need a Google OAuth client, and you create it in your own Google Cloud project, because Anthropic neither provides nor operates one for this flow.

**1. Configure the consent screen.** In the Google Cloud Console, select the project where you enabled Claude models and open **APIs & Services → OAuth consent screen**.

- If the project belongs to a Google Workspace organization, choose **Internal**. Only users in your Workspace can use an Internal app, and Google does not require verification, whichever scopes it requests. This is the strongly recommended choice for enterprise deployments.
- If the project is outside a Workspace organization, you must choose **External**. The sign-in requests `https://www.googleapis.com/auth/cloud-platform`, which Google classifies as a sensitive scope, so publishing beyond test users requires Google's OAuth verification process.

**2. Create the client.** Open **APIs & Services → Credentials**, choose **Create credentials → OAuth client ID**, and pick **Desktop app** as the application type. Skip redirect URIs, since Desktop-app clients automatically permit loopback redirects of the form `http://127.0.0.1:<port>`.

**3. Record both values.** Google generates a **Client ID** ending in `.apps.googleusercontent.com` and a **Client secret**.

**4. Distribute them.** Put the client ID and the secret in the managed configuration that you deploy to devices. Including the secret there is safe: Google does not treat it as confidential for installed applications, and PKCE together with the loopback redirect protects the flow.